**Q: I'm completely new to AI assistants. What kinds of things could I actually ask Claude to do for me?**

Anthropic's claude.com homepage lists several kinds of work that Claude can take on. According to the company, Claude can process large amounts of information, brainstorm ideas, and generate both text and code. The list continues with help that is more personal: Claude can help you understand subjects, coach you through difficult situations, and simplify your busywork so that you can focus on what matters most. Anthropic does not present these as the complete set, since the list ends with "and so much more." The homepage introduces the capabilities with the line "If you can dream it, Claude can help you do it," which is Anthropic's own framing of the product.